A researcher made only a handful of test calls to the Claude API last month, worth a few dimes in total. No bill arrived. She checks her spam folder, then drafts a message asking whether her billing email address is broken.

Nothing is wrong with the address. Claude API invoices below $0.50 aren't charged on their own, because $0.50 is the minimum amount Anthropic's billing system can charge. Very light usage can therefore pass without producing an invoice. The amount doesn't vanish, though. It rolls forward and shows up on the next invoice as an applied balance, the line that records an existing account balance being applied automatically. She can discard her draft and look for the "Applied balance" line when her next invoice comes in.